**Handoff note: taking over our Compliance API Activity Feed integration**

You are inheriting the job that reads Anthropic's Compliance API Activity Feed, so here is what I wish I had known in my first week.

The feed is the place to audit what happens across an organization. One endpoint, `GET https://api.anthropic.com/v1/compliance/activities`, returns authentication, chat, file, project, administrative, and platform activity, with the most recent entries first. Expect hundreds of distinct activity types. `claude_chat_created` and `claude_file_uploaded` are two of them.

Credentials come next. The scope to check is `read:compliance_activities`. Two kinds of key can call the feed, and the prefix tells them apart: `sk-ant-api01-` marks a Compliance Access Key, which has to carry that scope, and `sk-ant-admin01-` marks an Admin API key. The key travels in `x-api-key`, next to the version header:

```bash
curl --fail-with-body -sS \
  "https://api.anthropic.com/v1/compliance/activities?limit=1" \
  -H "x-api-key: $ANTHROPIC_COMPLIANCE_ACCESS_KEY" \
  -H "anthropic-version: 2026-10-21"
```

That command does not carry over unchanged to every platform. On Claude Platform on AWS, and on Claude Models on Google Cloud (Anthropic managed), a request goes to the platform's own base URL and authenticates with the platform's credentials in place of a key.

People will ask you how far back the data goes. Retention is 6 years, but recording started on the day the Compliance API was first enabled for the organization, and nothing from before that point gets backfilled. One exception can surprise you. An organization enrolled in Access Transparency has those events recorded even while the Compliance API is off, so a few Access Transparency entries may be older than the enablement date.